The Step 3 subskill of the clinical-trial-protocol skill, found in Anthropic's anthropics/healthcare repository, asks Claude for drug administration instructions that depend on the route. For intravenous (IV) drugs it wants infusion preparation, infusion rate or duration, pump requirements and line flushing. Oral (PO) drugs need timing relative to meals and swallowing instructions, such as with water and do not crush. Subcutaneous (SC) drugs call for injection technique, rotation of injection sites and needle specifications. The subskill also asks for the dosing days within the cycle, with the example "Days 1, 8, and 15 of each 21-day cycle".